**Q: We're starting a support bot on the Claude API with about five tools. How much plumbing do we write for turns where Claude requests several of them?**

Probably none. For most applications the recommended choice is the Tool Runner in Anthropic's SDKs. It handles responses that contain multiple tool calls and formats the tool results that go back to Claude, so that code never has to exist in your project.

Write the loop by hand when you need direct control over how the calls run: custom batching, a custom order, or custom error handling. In that case your code collects the `tool_use` blocks (Claude's requests), runs them, and returns one `tool_result` block for each, all in the next user message.